An on-call engineer at a regional library network is writing a handover note after last night's recovery. The test command ran and the catalogue app is connected again, but she changed two things for the occasion and wants neither forgotten: automatic tidying is off, and several recurring jobs are on hold.

Both appear among the steps that return a restored self-hosted Claude Managed Agents deployment to service.

The first is idle cleanup, which is turned off in preparation for a restore. The step is to check when it's safe to turn it back on, so her note asks the next engineer to make that check before re-enabling it.

The second applies only if scheduled deployments were paused. The decision goes to the people who created them: she asks each creator to unpause the ones that they still want, and she does not resume the whole set herself.